The Reports tag of the Zoom Phone API groups four operations, and every one of them is a GET request. Three return usage reports on charges, for calls, for fax and for SMS/MMS, and the fourth returns the operation logs report. The partner-built Zoom plugin in anthropics/knowledge-work-plugins gives their paths and operation IDs as follows.

```
GET /phone/reports/call_charges    GetCallChargesUsageReport
GET /phone/reports/fax_charges     Getfaxchargesusagereport
GET /phone/reports/sms_charges     GetSMSChargesUsageReport
GET /phone/reports/operationlogs   getPSOperationLogs
```